**Q: Claude told me "Your Claude admin has disabled sending direct messages to Claude." But I wasn't DMing it alone. This was a group chat in Slack with several people. Is that a bug?**

It's expected behavior. That reply from Claude Tag means an admin turned off direct messages to Claude, and the setting covers group DMs too. A group DM is a Slack direct message among several people, so adding more participants doesn't exempt it.

You have two ways forward. Ask your question in a channel instead, or ask your admin about turning direct messages on. Starting another group DM won't help while direct messages are turned off.